**Q: What goes in `field_values.json` for the research-agent pdf skill? Especially for ticking a checkbox.**

In the pdf skill of the research-agent demo (anthropics/claude-agent-sdk-demos), `field_values.json` lists the values to enter in a fillable PDF. Each entry has a `field_id` that must match the ID from `extract_form_field_info.py`, a `description`, a `page` that must match the `page` value in field_info.json, and a `value`.

```
[
  {
    "field_id": "Checkbox12",
    "description": "Checkbox to be checked if the user is 18 or over",
    "page": 1,
    "value": "/On"
  }
]
```

To check a checkbox, set `value` to that field's `checked_value`, which is "/On" in this example. For a radio button group, use one of the `value` entries in its `radio_options` list.